`service_account_id` and `workspace_role` are the two body parameters of the Claude API endpoint `POST /v1/organizations/workspaces/{workspace_id}/service_accounts`, which adds a service account to a workspace. `service_account_id` is a string containing the tagged ID of the service account to add. `workspace_role` is the role to assign to the account in that workspace. A body using both looks like this:

```json
{
  "service_account_id": "svac_01SDCCSbTxrXDpWc1phhtcfK",
  "workspace_role": "workspace_admin"
}
```